A freelance developer, Tomasz, has a demo in an hour. His C# app refuses to create its Claude client, and the cause is a third-party plugin built for an older generation of the `Anthropic` package. The plugin's author has not shipped an update, and Tomasz has no code to rebuild it from.

He has hit the major-version compatibility check that the Anthropic C# SDK added in 13.11.0 (2026-11-19). It throws `AnthropicException` when a library in the app was compiled against another major version of `Anthropic`. An `AppContext` switch turns the check off, and the call has to run before the client is built:

```csharp
AppContext.SetSwitch("Anthropic.CheckAssemblyVersionCompatibility", false);
// build the client after this line
```

The switch only removes the exception. The mismatched plugin can still misbehave without an error, so upgrading or rebuilding it remains the actual fix.